The number in `mcp.max_result_bytes` is a byte count: the most of one MCP tool result that a session keeps on a self-hosted Claude Managed Agents server. Anything past that count is dropped by the server. The default is `8388608`, which is 8 MiB, and the smallest value you can set is `1024`. A value above the default doesn't admit larger responses, since the server refuses any response over 8 MiB. The environment variable is `CMA_MCP__MAX_RESULT_BYTES`.